Priya, a backend engineer, is sketching a client library and needs to know how many calls it takes to cover the items that are attached to Claude chats and saved in versions. She also wants to know what value each call is looked up by.

The Artifacts resource of the Claude Compliance API has two endpoints, and both use GET. Each one is addressed by an artifact version ID, written `artifact_version_id` in the path:

```
GET /v1/compliance/apps/artifacts/{artifact_version_id}
GET /v1/compliance/apps/artifacts/{artifact_version_id}/content
```

The first returns the metadata of an artifact version, such as its title, type and size. The second downloads that version's content. Priya's library therefore needs two methods, one for metadata and one for content, and both take the same argument: a version ID in a form like `claude_artifact_version_abc123`.